**Claude Tag says my gateway is already in a bundle. I took that as an error, since surely it's one bundle per gateway. So how do I get it into more channels?**

That note at the bundle step isn't an error, and there is no one-bundle rule. A Claude Tag gateway can sit in several access bundles at once, and it applies wherever any of those bundles apply. The **Access bundle** list simply leaves out the bundles the gateway already belongs to and offers the rest.

You have two ways to extend its reach. One is adding it to a further bundle from that list. The other needs no additional bundle: take a bundle the gateway is already in and apply that bundle to the places where you need the gateway.